**Q: If refreshing an MCP server's tools fails, does my agent lose that server's tools? I've been assuming an error wipes them.**

No. When the re-query fails, the previous tool set is kept. In the TypeScript Agent SDK, the `RefreshMcpTools` tool returns an array with one entry per MCP server, and each entry's `status` tells you what happened:

- `refreshed`: the re-queried tool list was applied.
- `error`: the re-query failed, and the server's previous tool set was kept.
- `not_connected`: the server has no live connection to query.

So an `error` status means that the server's earlier tools stayed in place and the new list wasn't applied. It's distinct from `not_connected`, where there was no connection to ask. Results are per server, so check every entry in `RefreshMcpToolsOutput`.